**ZDR and GitHub repos in Claude Managed Agents: yes, no, or "it depends"?**

No, with a single exception. GitHub access in Claude Managed Agents, a beta feature, is not eligible for zero data retention (ZDR). The exception is self-hosted Managed Agents under Legacy ZDR. If that doesn't describe your setup, ZDR does not cover the sessions in which your agent works on a mounted repository.

Keep in mind what a session is: a stateful resource. Its transcript stays stored until you, the developer, delete it. Once the agent has finished its GitHub work and you no longer want the transcript kept, deleting it is a step that you have to take yourself.